Debugging a library catalog assistant, a developer is puzzled that the error points near the top of the chat, although the latest request adds only a patron's question:

```text
messages.2.content.0: a `tool_result` can set `status: "running"`, or follow an earlier result of the same call, only when the call's tool is a custom tool that the request defines.
```

This 400 `invalid_request_error` from the Claude Messages API concerns async tools. The path names the first block of the third message, a running result from an earlier interlibrary search. A call with a running result needs its tool defined as a custom tool for as long as that result is in `messages`, so an old result can trigger the error in a request that sends no new result.

If the definition was removed, the developer restores it. If the tool isn't custom, the call's results get replaced with one final result.